**Q: Just got a long decision letter from a journal. Is there a sensible way to set up a Claude skill for sorting reviewer feedback without losing what they actually said?**

Yes, and keeping their exact words is the key. Claude Academy's AI Fluency for Scientists (beta) course lists "reviewer comments" as a well-scoped skill (written instructions that Claude opens when a job matches). It asks Claude to split the letter into a table with one comment per row, word for word, numbered R1.1, R1.2 and so on. Comments asking for the same thing are grouped, each is marked as new analysis, a text change or a rebuttal, and a column stays empty for your response.

Because nothing is paraphrased, you can check the table against the letter. Every revision starts this way, and sorting long text suits an AI.